**An overnight run hits a paused tool call**

Nobody is at the keyboard when a Claude Managed Agents session (beta header `managed-agents-2026-04-01`) pauses on the tool-use event `sevt_abc123`. For an unattended run the correct answer is `deny`, and answering `allow` to every paused call is never right. In general the choice between `allow` and `deny` comes from asking a person or applying the developer's own rule. The client copies the paused event's `id` into `tool_use_id` and posts to `/v1/sessions/$SESSION_ID/events`:

```json
{"events": [{"type": "user.tool_confirmation", "tool_use_id": "sevt_abc123", "result": "deny"}]}
```

This reply type is called `user.tool_confirmation`.